A graduate student named Tobias has a semester of survey results to analyze. A labmate told him that Anthropic publishes an add-on that makes Claude work like an analyst, but he doesn't know how to get it onto his setup.

What he wants is the Data Analyst plugin from Anthropic's GitHub repository anthropics/knowledge-work-plugins, and installing it takes two commands, run in this order:

```
claude plugin marketplace add anthropics/knowledge-work-plugins
claude plugin install data@knowledge-work-plugins
```

The first command adds the repository as a plugin marketplace. The second installs one plugin from that marketplace. Tobias should note the name in the second line: although its title is Data Analyst Plugin, the plugin is installed as `data`, followed by `@knowledge-work-plugins` to identify the marketplace added in the first step.